A fitness franchise is moving every regional group into one Slack Enterprise Grid, a Slack arrangement that contains multiple workspaces. The developer writing its onboarding job wonders whether each workspace has to be registered with Claude one by one.

Mostly, connecting does the work. In the Claude Tag API (beta, Claude Enterprise organizations only), a workspace is set up, meaning Claude Tag holds a settings record and an API ID for it, when an organization owner connects it in claude.ai. When the owner connects an Enterprise Grid, up to 200 of its workspaces are set up shortly afterward.

Two details shape the job. Setup follows the Grid connection after a short delay, so List Slack Workspaces may be incomplete if it is called immediately. The ceiling is 200, so a Grid larger than that will still have workspaces with no record.